**Q: SEP-985, client vs server obligations. Short version?**

Model Context Protocol (MCP) proposal SEP-985 (created 2025-07-16, status Final) stated the update in two lines:

```
Clients MUST interpret the WWW-Authenticate header, and fallback to probing for metadata if not present.
Servers SHOULD return the WWW-Authenticate header
```

The hard obligation lands on clients: they have to read WWW-Authenticate, the HTTP response header that can point to the OAuth 2.0 protected resource metadata, and probe for that metadata when the header is missing. For servers, sending the header is recommended rather than mandatory. SEP-985 records the design as accepted and does not track later changes, so confirm current wording in the MCP specification and its changelog.